A test engineer named Olumide is faking API replies for an offline test suite. His homemade fixture for a skill lookup sets `source` to the plain string `"custom"` and uses date-only values, and he suspects it doesn't resemble a real reply.

The example response of the Claude API's Get Skill endpoint (`GET /v1/skills/{skill_id}`) gives him values to copy. There, the top-level `type` is `"skill"`, and `source` is an object with its own `type` key: `{"type": "custom"}`. The ID reads `skill_01JAbcdefghijklmnopqrstuvw`. Both `created_at` and `updated_at` are full timestamps, shown as `2024-10-30T23:58:27.427722Z`.

Olumide should nest `source`, use that timestamp style, and keep the two `type` keys apart. His tests should not assert the ID's shape, because the format and length of skill IDs may change over time.